A warehouse-robotics team wants one of its saved `ant` CLI sign-ins to always send Claude API requests to a different API host. So far, Kwame has typed `--base-url` on every command, and he wonders which settings can be stored with the sign-in itself.

The CLI keeps such settings in a profile, and `ant profile set` can write six keys: `workspace_id`, `base_url`, `organization_id`, `scope`, `client_id`, and `console_url`. Kwame needs `base_url` (the host below is a placeholder):

```bash
ant profile set base_url https://api-host.example.com --profile robotics
```

With the latest version of `ant`, and with no key or token piped to the command, requests that pass `--profile` ignore `ANTHROPIC_BASE_URL`. They go to `--base-url` if it is passed, otherwise to the profile's `base_url`, and to `https://api.anthropic.com` if the profile has none. If he later changes `workspace_id`, he must sign in again under that profile to get a token for the new workspace.